**Q: Moving a pipeline to Claude Mythos 5.2 inside a CMEK organization. I heard JSON outputs are off there, so I'll wrap the schema in a strict tool instead. Good workaround?**

No, that route is closed too. In a CMEK organization, the Claude API's structured outputs are unavailable for Claude Mythos and Claude Fable models, and the restriction covers both features: JSON outputs (`output_config.format`, which shapes the response) and strict tool use (`strict: true`, which holds tool inputs to their schemas).

For those models in that kind of organization, remove `strict` from your tool definitions, send no `output_config.format`, and validate what comes back in your own code before you use it. The restriction names only the Fable and Mythos families.